**Keeping Claude Desktop's limits after adding managed settings to an SSH host**

Giving a remote machine its first managed settings, when it previously had neither a managed settings file nor an MDM policy, carries a side effect: Claude Code in SSH sessions can cease to apply the limits set by Claude Desktop's own policies. To preserve them, put `parentSettingsBehavior` in the settings being added:

```json
{
  "parentSettingsBehavior": "merge"
}
```

The machine's copy of the key doesn't count in sessions governed by server-managed settings, where Claude Code takes the key only from the server-managed settings.